Chasing an odd behaviour in Claude Code, Raj could not tell whether one of his hooks, an MCP server or his CLAUDE.md instructions was responsible. He had been renaming files and switching things off one at a time to reach a bare setup.

Simple mode, controlled by `CLAUDE_CODE_SIMPLE`, offers that bare setup, and two February 2026 releases shaped it. In Claude Code 2.1.49 (February 19, 2026), simple mode gained the file edit tool in addition to the Bash tool, which allowed direct file editing. In version 2.1.50 (February 20, 2026), it also began disabling MCP tools, attachments, hooks and CLAUDE.md file loading for a fully minimal experience.

On 2.1.50 or later, Raj could still have Claude run commands and edit files in simple mode, while his hooks, MCP tools, attachments and CLAUDE.md instructions stayed out of the session.